An advisor who has seen a finished brief inside Zocks's product UI won't get that brief through the Zocks MCP connector. What the connector returns are separate pieces, described as "atomized reads": contacts, meetings, AI results for each meeting, and insights. With no "prep" endpoint to call, Claude has to assemble the meeting picture from those pieces. This account of Zocks, and the instruction that follows from it, appear in the `/pre-meeting` skill of Anthropic's Claude for Financial Advisors plugin.